`respx` and `pytest-httpx` are mocking tools that patch `httpx`, so they see Anthropic Python SDK requests, which use `httpx2`, only after `httpx2.alias_httpx()` has run. Under `pytest`, their plugins import `httpx` before `conftest.py` runs, which makes a call there too late. Put the call in a module of your own, here named `early_alias`:

```python
# early_alias.py
import httpx2

httpx2.alias_httpx()
```

Then have `pytest` load that module first:

```bash
python -m pytest -p early_alias
```